# Four mistaken beliefs about content placed ahead of a late tool result

Async tools in the Claude Messages API let an application answer a tool call with a running result (`status: "running"`) and send more `tool_result` blocks for the same call afterward. Those follow-up blocks are late results. The error `` `tool_result` blocks must come before other content `` concerns what sits ahead of a late result, and it is easy to misread in four ways.

**"Claude got confused by the order of the blocks."** Claude never saw the request. The API returns this error as a 400 `invalid_request_error` before it calls Claude, so changing the prompt's wording is the wrong place to look. The repair belongs in the layout of `messages`.

**"Only text is a problem."** An image is other content as well. A screenshot ahead of a late result triggers the error exactly as a sentence would.

**"Each entry in `messages` is checked separately."** Consecutive `user` messages are merged by the API. Whatever the `user` message directly before the late result holds is therefore treated as preceding that result.

**"My late result is the first block of its message, so the order must be right."** Being first in its own message is not enough. Suppose one `user` message carries the text "Any news on the export?" and the next `user` message opens with the late result. After the merge, the question comes first and the result second, and the request fails with the same 400. When the message holding the result looks correct, inspect the entry just above it: a `user` message with text or an image in that position is the cause.